**Timeline: A Developer's Lifecycle Under the Claude Apps Gateway**

The Claude apps gateway is the self-hosted control plane for Claude Code on Amazon Bedrock and Google Cloud that Anthropic introduced on June 29, 2026. A developer's time with it passes through these stages.

**Onboarding.** The organization adds the developer to its Identity Provider (IdP), the system against which the gateway authenticates people.

**Machine setup.** An administrator configures the `forceLoginMethod` and `forceLoginGatewayUrl` parameters in `managed-settings.json` on the client machine. The developer uses the same `claude` binary that developers already install, which is also the binary in which Anthropic builds and ships the gateway.

**First boot.** The client connects to the organization's gateway.

**Sign-in.** The `/login` flow is gateway-aware. The client applies managed settings automatically at this point, and the gateway issues a short-lived session rather than leaving a long-lived secret on the machine.

**Daily work.** Policy is enforced consistently on every request. Anthropic attributes this consistency, along with the gateway-aware login and the automatic application of settings, to the fact that the gateway and the client are built together.

**Offboarding.** The organization removes the developer from the IdP.